A developer at a publishing company already has a client-side add-on that handles Claude's refusals with a fallback. Now she wants long chapters continued automatically when they stop early, and she plans to list both add-ons on one client.

That pairing isn't allowed in the Anthropic Python SDK. `BetaAutoResumeMiddleware`, the beta middleware that finishes turns that stop early, cannot be combined with `BetaRefusalFallbackMiddleware`. To keep refusal handling alongside auto-resume, she drops the refusal middleware and uses the `fallbacks` request param, where that param is available.

```py
from anthropic import Anthropic, BetaAutoResumeMiddleware

client = Anthropic(middleware=[BetaAutoResumeMiddleware(max_resumes=3)])
```

She should plan for two behaviors. Fallbacks are not tried once a turn resumes. Also, with auto-resume on, a fallback model starts the text again instead of continuing it, so text before a `fallback` block can be repeated after it.